Priya runs IT for an engineering firm whose staff reach Claude through a company gateway. She wants each engineer to sign in with the same work account they use everywhere else.

Claude Desktop on 3P handles this with the managed-configuration key `inferenceGatewayOidc`, shown in the app as "Gateway SSO IdP (OIDC)". It is an object, available since version 1.6889.0, that describes an external identity provider (IdP) for gateway sign-in. The user's token from that issuer is sent to the gateway as the Bearer credential.

One job stays with Priya's gateway: it must check the token's audience, the `aud` claim. Without that check, it accepts any token from her tenant. The key is deprecated in favor of `inferenceIdpOidc`, although it will keep working and no end date has been set.